People in an organization can add a plugin marketplace from a git repository on claude.ai, and an administrator may want the marketplace blocklist used for Claude Code to cover that action too. It does when the blocklist key, `blockedMarketplaces`, is set in the claude.ai admin console. In that case claude.ai applies the list whenever any member of the organization adds a git-repository marketplace there.